**A command entry with no output entry after it**

A developer reading logs from a Claude bash tool integration finds a command on the last line and no output following it. The command hung, yet it is on record, because it was written down before the shell received it. A command that broke the session would have been captured the same way. This result comes from sending every command through one function that records the command first and the output after completion, the single logging wrapper recommended for keeping an audit trail.